Briefs, motions and legal memoranda grounded in primary law are the documents that one Claude marketplace listing says users can draft from their research, and it names developing arguments as a further use. That claim belongs to the listing for Midpage Legal Research, a plugin connecting Claude to US case law, statutes, regulations and agency guidance for people with a Midpage account.